**We want to validate plugin marketplaces in CI, some from GitHub repos and some from zips. How many calls can we make?**

Ten requests per minute per organization, in total. The Plugins API (Claude Enterprise organizations only) has two plugin marketplace validation endpoints, Validate Plugin Marketplace Repository and Validate Plugin Marketplace Archive, and they share that one limit. Six repository checks and four archive checks in the same minute use it up.

A second limit also applies. Although Validate Plugin Marketplace Repository is a `POST` to `/v1/organizations/plugin_marketplaces/validate_repository`, each request counts toward the 300 requests per minute that Plugins API `GET` requests share. Include your validation calls when you plan around that allowance.